One sale, for a consultant who resells software, involves priced items, a written offer and a trail of conversations with the buyer. To connect these records in HubSpot through the API, the consultant needs built-in association type IDs, the directional numbers that identify each kind of link. The HubSpot plugin's API reference in Anthropic's claude-tag-plugins repository gives them.

For items and offers, deal → line_item is 19, line_item → deal is 20, quote → deal is 64 and deal → quote is 63.

For engagements, meaning calls, emails, meetings, notes and tasks, the links to a contact are call → contact 194, email → contact 198, meeting → contact 200, note → contact 202 and task → contact 204.

A stale ID silently links the wrong records, so when in doubt the consultant should confirm the values live:

```
GET /crm/v4/associations/{from}/{to}/labels
```